**Where do I see and change what Claude Code remembers?**

*I ran `/init` and want to tweak the `CLAUDE.md` it produced. I've also heard about something called auto memory, and I'd like to look at what's in it or switch it off. Are those separate commands?*

One command covers all of it: `/memory`. In a Claude Code session it does three things. It lets you edit your `CLAUDE.md` files, enable or disable auto memory, and view the auto memory entries.

```
/memory
```

It pairs naturally with what you already did. In a first session in a repository, `/init` generates a starter `CLAUDE.md` and `/memory` is how you refine it afterward.